**Ending billing automatically when a trial lapses**

Bike shops try a repair-estimate writer for a month at their own Claude expense. When a shop doesn't continue, the developer wants a scheduled Python job to cut the tie.

Linked billing in Claude Platform OAuth (beta) supports this with a revocation request to `auth.claude.com`, sent with the app's client authentication. Here that is a client assertion, a JWT for the app's **Expected audience**, read from the file named by `CLIENT_ASSERTION_FILE`. The `httpx2` package comes with the Anthropic SDK.

```python
import os
from pathlib import Path

import httpx2

connection_id = "ocon_01HV9Z"  # stored when the shop linked

response = httpx2.post(
    "https://auth.claude.com/v1/oauth/revoke",
    json={
        "connection_id": connection_id,
        "client_id": "clid_01ABcDeFgHiJkLmNoPqRsTuV",
        "client_assertion_type": "urn:ietf:params:oauth:client-assertion-type:jwt-bearer",
        "client_assertion": Path(os.environ["CLIENT_ASSERTION_FILE"]).read_text().strip(),
    },
    timeout=10,
)
if not response.is_success:
    raise RuntimeError(f"Revoke failed: {response.status_code} {response.text}")

print(response.json()["revoked_connection_ids"])
```

The printed list names the connections that the request ended. New requests that bill the shop then stop until the app exchanges the code of a new approval.